The data handling terms for Claude Managed Agents (beta) have two parts. The feature is not eligible for zero data retention (ZDR), except for self-hosted Managed Agents under Legacy ZDR, and it is not eligible for HIPAA. Those terms apply to three endpoints:

```
/v1/agents
/v1/sessions
/v1/environments
```